**Q: The URL we gave our Kubernetes dispatcher redirects to the real server host. I assumed that's harmless since HTTP clients follow redirects. Any reason to change it before upgrading self-hosted Claude Managed Agents from 0.16.0?**

Yes. The dispatcher in the new release does not follow redirects, so if the address in its `ANTHROPIC_BASE_URL` responds with one, requests to the new release can fail. This applies to upgrades of self-hosted Claude Managed Agents from 0.16.0 or earlier. Set `ANTHROPIC_BASE_URL` to your server's final address, the one the redirect points to.

Make the change with the dispatcher stopped. The dispatcher manages sandboxes, and altering its `ANTHROPIC_BASE_URL` while it runs can delete sessions' files. Confirm that reading a session through the final address returns `200` before you apply the setting and start the dispatcher again.